`ValidateJWT` is an example function in the Windows Meeting SDK authentication guide of the Zoom plugin for Claude (`anthropics/knowledge-work-plugins`). It inspects a JWT (JSON Web Token) before the app uses it and returns false if the token is shorter than 100 characters, does not start with `eyJ`, or lacks exactly two dots separating three parts. Error logging is omitted below.

```cpp
bool ValidateJWT(const std::wstring& jwt_token) {
    if (jwt_token.length() < 100) return false;
    if (jwt_token.substr(0, 3) != L"eyJ") return false;
    int dotCount = 0;
    for (wchar_t c : jwt_token) {
        if (c == L'.') dotCount++;
    }
    if (dotCount != 2) return false;
    return true;
}
```